`block[:type] == :tool_result` is the innermost of the checks that protect an edit to tool results in the Claude Ruby SDK's beta tool runner. Three conditions on the last message come before it: the message exists, its role is `:user`, and its content is an array.

```ruby
tool_results_message = runner.params[:messages].last

if tool_results_message && tool_results_message[:role] == :user && tool_results_message[:content].is_a?(Array)
  tool_results_message[:content].each do |block|
    if block[:type] == :tool_result
      block[:cache_control] = {type: "ephemeral"}
    end
  end
end
```

Blocks of any other type are left as they are. The role and the type are both compared with symbols.